**How do I delete a deployment?**

*Looking for `deployments.delete` on Claude Models on Google Cloud (Anthropic managed) and coming up empty.*

That permission isn't among the eight for deployments. Two are read-only (`deployments.get` and `deployments.list`), and the other six guard write routes, all of which use `POST`:

```
POST /v1/deployments                           deployments.create
POST /v1/deployments/{deployment_id}           deployments.update
POST /v1/deployments/{deployment_id}/archive   deployments.archive
POST /v1/deployments/{deployment_id}/run       deployments.run
POST /v1/deployments/{deployment_id}/pause     deployments.pause
POST /v1/deployments/{deployment_id}/unpause   deployments.unpause
```

You can pause a deployment or archive it, and each action has a Google Cloud IAM permission of its own. The predefined roles `roles/claude.user` and `roles/claude.admin` include all six write permissions.